**Adding a rule to hipaa-default**

`hipaa-default`, Claude Code's mod for organizations under HIPAA, keeps its rules in a fixed layout, and a new rule needs three additions. The first is one file under `hooks/rules/`, where existing rules such as `hooks/rules/blocked-tool.ts` live. The second is one hook, together with its `.catch`, in `hooks/register.ts`; the `.catch` is what refuses and passes the same callers where a hook fails. The third is one row in the rules table of the mod's README, `mods/hipaa-default/README.md`.